A warehouse software team has a Python prototype that logs how many prompt tokens Claude stored and how many it reused. They are porting the logger to a Go service and a Java dashboard, and the field names copied from the prototype don't resolve.

Those numbers are the prompt caching usage fields of the Claude API, and their spelling depends on the SDK language. The API's `cache_creation_input_tokens`, which counts tokens written to the cache, is `cacheCreationInputTokens` in Java and PHP and `CacheCreationInputTokens` in C# and Go. The API's `cache_read_input_tokens`, which counts tokens retrieved from the cache, is `cacheReadInputTokens` in Java and PHP and `CacheReadInputTokens` in C# and Go. The Go service therefore needs the forms that begin with a capital letter, and the Java dashboard needs the forms that begin in lowercase.